`agent.mcp_tool_use` and `agent.mcp_tool_result` record a call to an MCP server tool and its result in Claude Managed Agents (beta). Prebuilt agent tools, such as bash and file operations, have their own pair: `agent.tool_use` and `agent.tool_result`. Custom tools work differently because the second half comes from you. The agent emits `agent.custom_tool_use`, and if the call is allowed, your application responds with a `user.custom_tool_result` event.